Building an emergency button for a real estate brokerage's staff portal, a developer wonders what payload to send to log an agent out of Claude everywhere, and how to tell that it worked, since the returned record looks identical to the one before.

The Claude Admin API's sign-out request, in beta for Claude Enterprise (claude.ai) organizations, has no body. It takes only the member's `id`, which the member list returns. The Python SDK sends the required beta header itself:

```python
client = anthropic.Anthropic()

user = client.beta.organization.users.sign_out("user_01AbCdEfGhIjKlMnOpQrSt")

print(f"id: {user.id}")
```

Success is a 200 with the `user` object, whose role and other fields are unchanged, so an identical record is expected. The Enterprise Admin API key needs `write:members`.